**When caching silently does nothing on Sonnet 5**

A request marked with `cache_control` can succeed without caching anything, and no error will report it. On Claude Sonnet 5 this happens when the prefix, meaning the content up to the cache point, falls short of 1,024 tokens. Once the prefix meets that minimum, storing it for the default five minutes is billed at 1.25 times the normal input price, and each later read at one tenth of that normal price. These Sonnet 5 numbers belong to prompt caching on the Claude API.